JSON Schema is the format used to describe tools to Claude, including tools built for Claude on Amazon Bedrock, but it is not just an LLM (large language model) concept. It is commonly used for data validation across many programming contexts. Plenty of online tools exist that can help you generate a schema for a function you want Claude to call.